# Version checklist: mod behavior across Claude Code releases

Mods are plugins that run code inside Claude Code. Several behaviors that matter to administrators depend on the installed version, so a fleet on mixed versions won't act uniformly.

**v2.1.288: `CLAUDE_CODE_DISABLE_NONESSENTIAL_TRAFFIC`.** Earlier versions refused every mod's `$.http.fetch` request when this variable was set. From this version the variable stops only the mods built into Claude Code and any `$.http.fetch` request that carries the session's Anthropic credentials. Mods installed by you or your users can still fetch. Check whether any policy relied on the older behavior.

**v2.1.326: safe mode.** `claude --safe-mode` starts a session with users' mods off, which helps establish whether one of them caused a problem. From this version your organization's mods remain on in that mode.

**v2.1.328: `telemetry.log`.** The built-in guard, `sec-default@builtin`, loads on machines with managed settings or `managed-mcp.json`, and in sessions on `/login` credentials for a Team or Enterprise plan. By default it passes over hooks that a user's mod registers on a set of events. That set includes `skill.prompt` (a skill's text as expanded for Claude), `attribution.text` (commit or pull request attribution), `session.compact` (compaction of the conversation) and `settings.read` (for example a `$.settings.read` call). In v2.1.328 or later it also includes `telemetry.log`, the event for a record bound for an OpenTelemetry collector.

**v2.1.333: the `Ask` render site.** A mod running in the terminal can use `Ask` to draw above the permission prompt. The prompt itself still appears as Claude Code draws it.